The process-optimization skill in Anthropic's Operations plugin closes its four-step analysis framework with "Measure Impact". That step lists four metrics for judging a process improvement: time saved per cycle, error rate reduction, cost savings, and employee satisfaction improvement. It follows the steps that map the current state, identify waste and design the future state of the business process.